An engineering manager wants to package her team's routines for Claude Cowork: preparing for standups, filing tickets, sorting the backlog, and reaching the team's tools. She has seen a one-skill plugin but wants a model that uses every kind of component.

Anthropic's knowledge-work-plugins repository has one. Inside the cowork-plugin-management plugin, the create-cowork-plugin skill carries a reference file, `example-plugins.md`, with three templates of rising complexity. The full-featured template is called `engineering-workflow`. Alongside its skills, manifest and README, it contains these four files:

```
engineering-workflow/
├── agents/
│   └── ticket-analyzer.md
├── hooks/
│   └── hooks.json
├── .mcp.json
└── CONNECTORS.md
```

The agent analyzes tickets, the hooks file defines a `SessionStart` command, `CONNECTORS.md` explains the tool placeholders, and `.mcp.json` declares the external servers. She can follow this layout when building her own plugin.